Context editing, the feature that selectively clears content such as tool results and thinking blocks from conversation history, is available on all supported Claude models. Those models include `claude-opus-5-6`, `claude-sonnet-5-6`, `claude-haiku-5-5`, `claude-fable-5-2` and `claude-mythos-5-2`. The feature is in beta, and Claude API requests turn it on with the header `context-management-2025-06-27`.